Bundle credentials are among the parts of a Claude Tag Bundle that the API can change, but their secrets can't be read back. A Bundle is a named set of access, including credentials for outside services, that Claude uses in the Slack channels or workspaces where it is attached. No endpoint of the Claude Tag API (beta, Claude Enterprise organizations only) returns a credential's secret, so having the `read:claude_tag` scope doesn't expose one.